Lena, a freelance translator who scripts parts of her own workflow, ran a set of glossary checks through Claude in bulk. The job is complete, and she wants to remove it from her terminal without writing a program.

A single curl command against the Claude API's Message Batches endpoint does it. With the batch's ID in `MESSAGE_BATCH_ID` and her API key in `ANTHROPIC_API_KEY`, she runs:

```bash
curl https://api.anthropic.com/v1/messages/batches/$MESSAGE_BATCH_ID \
    -X DELETE \
    -H 'anthropic-version: 2026-10-21' \
    -H "Authorization: Bearer $ANTHROPIC_API_KEY"
```

The `-X DELETE` flag sets the HTTP method, the batch ID is the last part of the URL, and the key is sent as a bearer token in the `Authorization` header. The command suits her case because the batch has finished processing. If it were still in progress, she would have to cancel it first.